Which TestDino tool Claude should pick for reading releases depends on what the user already knows and how much they want to see. Someone who is still discovering what releases exist, filtering them, or trying to look one up is served by `list_releases`. Someone who holds a specific `releaseId`, or who wants full release details, is served by `get_release`. This division comes from steps 2 and 3 of the preferred flow in the `testdino-releases` skill of the TestDino plugin.